**Explaining a policy or reporting on the workforce**

When a company's rules on remote work, travel, expenses, benefits or PTO (paid time off) need to be found and explained, Anthropic's HR Plugin handles the job with the slash command `/policy-lookup`. A different need, a report on org health, diversity, attrition or headcount, is met by the same plugin's `/people-report` command. The plugin is published as `human-resources` in the `anthropics/knowledge-work-plugins` GitHub repository.